All the Claude Console forms are filled in for a climbing gym's class-description writer on an Azure VM Scale Set. The developer wants a clear pass-or-fail check before wiring up the real prompts.

For Workload Identity Federation (WIF) with an Azure managed identity, the test runs on the Azure resource itself, since the workload fetches its Microsoft Entra token from the platform's token endpoint. That endpoint is the Azure Instance Metadata Service (IMDS) on VMs and VM Scale Sets, or the `IDENTITY_ENDPOINT` service on App Service, Functions and Container Apps. The workload then exchanges the Entra token at `POST /v1/oauth/token`.

A pass has three signs: a `200` status, an `access_token` beginning with `sk-ant-oat01-`, and an `expires_in` value expressed in seconds. A failure appears as a `401` `authentication_error` with the message `Authentication failed`, and the Claude Console's authentication history page gives the deny reason.